**Past Retail Technology Rollouts Compared with the Approach Anthropic Recommends for AI**

Anthropic's Enterprise AI Transformation Guide for Retail treats staff skepticism about AI as legitimate. Retail professionals, it says, have seen many initiatives that promised to make their lives easier but instead added burden and lost customer trust.

What went wrong before, in the guide's account:

| Initiative | Result |
|---|---|
| E-commerce platform migrations | Disrupted sales during peak season |
| "Omnichannel" systems | Created more integration problems than solutions |
| Personalization engines | Recommended irrelevant products |
| Inventory systems | Showed phantom availability |
| Marketing automation | Generated off-brand content |

What the guide asks retailers to do with AI, set against what it asks them to avoid:

| Topic | Recommended | Instead of |
|---|---|---|
| History | Acknowledge past technology disappointments | Ignoring them |
| Measurement | Track actual impact on customer experience and sales | Tracking just technical metrics |
| Creativity | Emphasize that AI enhances human creativity in merchandising and marketing | Presenting it as a replacement |
| Timing | Demonstrate quick wins in 30-60 days | Asking for multi-year faith |

Two further commitments complete the guide's list. Employees should have clear mechanisms to provide feedback and influence implementation. Leadership should also commit to sunset, meaning retire, any AI application that doesn't deliver on its value proposition.

Most of these remedies concern how staff are treated rather than which software is chosen. That fits a broader position in Anthropic's guide: technical solutions by themselves cannot drive transformation, so a retailer's people, its processes and its workflows have to evolve together with the technology.